Someone with a backlog, a scanner or a release process that they would like Claude's help on fits part of the attendee profile for one of Anthropic's security workshops. That person should also have completed Cyber Level 1 or be using Claude for security work already. Anthropic describes people who meet both conditions as the ones who should attend "Claude for Security Leaders, Level 2."